**`github`, `url`, and `git-subdir` plugin sources**

These three plugin source types in a Claude Code `marketplace.json` all fetch from git. `github` takes `repo` in `owner/repo` form, plus `ref` and `sha`. `url` takes `url`, `ref`, and `sha`, and works for any git repository addressed by URL. `git-subdir` takes `url`, `path`, `ref`, and `sha`, and fetches one subdirectory of a git repository with a sparse checkout.

```json
"source": { "source": "github", "repo": "your-org/formatter" }
```